**Q: Which features do our people keep, and which do they lose, if we go from Claude Enterprise to Claude Desktop on our own cloud provider?**

Most day-to-day features remain. Claude Desktop on 3P, Anthropic's term for Claude Desktop on a third-party provider, includes Chat, Cowork, projects, artifacts, memory, scheduled tasks, file upload, skills, plugins, connectors, and Code.

Voice mode, Claude Security, and Claude Tag aren't available. Claude in Chrome works only if you use the Enterprise Admin Console. After the cutoff date, the last day your users can access work in claude.ai, they no longer have the Claude mobile apps or claude.ai and work in Claude Desktop on their work computer.